**Q: How do I get everything below the YAML header in a Claude Code plugin settings file? My markdown has `---` lines in it too, which worries me.**

A: Count the markers with `awk`, as the parsing reference in the plugin-dev toolkit's plugin-settings skill does for `.claude/plugin-name.local.md` files:

```bash
FILE=".claude/my-plugin.local.md"
BODY=$(awk '/^---$/{i++; next} i>=2' "$FILE")
```

The pattern `/^---$/` matches each `---` line, and `{i++; next}` increments a counter and skips that line. The condition `i>=2` prints the lines that come after the second marker, which closes the YAML frontmatter. The result is the markdown body. As for your worry, the plugin-dev reference says the extraction still works when `---` appears in the markdown body.